**The AI Chief of Staff and the role of each feature**

The AI Chief of Staff is the example agent that the Claude Cookbook builds in Python with the Claude Agent SDK for executive decision-making workflows. Each SDK feature in it has a distinct job. Subagents, which have their own instructions and tools, take on specialized work such as financial analysis. Hooks keep audit trails and act as compliance guardrails, for example logging report edits to `chief_of_staff_agent/audit/report_history.json`. Output styles tailor communication to stakeholders. Slash commands such as `/budget-impact` give users short triggers for full prompts.